**How can I tell why Claude Desktop dropped some keys from our bootstrap response?**

*Most of our config applies, but a few keys the server returns never take effect. Is there a log?*

Yes. Claude Desktop's `main.log` records which keys it dropped and the reason for each. Its location depends on the platform:

| Platform | Path |
| - | - |
| macOS | `~/Library/Logs/Claude-3p/main.log` |
| Windows | `%LOCALAPPDATA%\Claude-3p\logs\main.log` |
| Linux | `~/.config/Claude-3p/logs/main.log` |

Expect one of three likely causes: the keys failed schema validation, they are structurally excluded, or origin pinning dropped them. The situation is different if the app is showing an **Apply settings from your organization?** dialog. Then nothing was selectively dropped; the entire response is waiting for the user's consent.